**A server-side record without conversations**

A reviewer who needs identity and configuration events from Claude for Government can get them on the server side, but a search there for what Claude said or which tools it called will come up empty. Conversation content and tool calls are excluded in every case. The interface that holds those identity and configuration events is the Compliance API.